Claude Duet, Anthropic's proactive agent, inherits the apps a user has connected to Claude, and switching an app off in one place switches it off in both. Disconnecting an app stops new access from that moment and deletes Claude's copy of its sign-in token. What Claude Duet already learned from the app stays until the user deletes their Claude Duet data. To cancel the access on the service's side as well, the user removes Claude in that service's own settings for connected apps.